`cost` is the object in each `data` row of an Analytics API cost response to a Claude for Government tenant usage key (beta). It holds four fields: `currency`, `amount`, `list_amount`, and `requests`.

```json
"cost": {
  "currency": "USD",
  "amount": "43157.180000",
  "list_amount": "43157.180000",
  "requests": 4698
}
```

The unit of `amount` is US cents, not dollars, even though `currency` reads `USD`. Usage on Anthropic-managed tiers is not counted in `amount`.